A freelance developer is filling in environment variables for a nonprofit's Zoom bot. The app has two clients, one for chatbot commands and one for Team Chat lookups, and she wonders whether each needs its own set of secrets.

In the Zoom Rivet multi-client example from the Zoom plugin's rivet-sdk skill (in Anthropic's knowledge-work-plugins repository), they share one set. Both `ChatbotClient` and `TeamChatClient` are constructed with these same three lines:

```javascript
clientId: process.env.RIVET_CLIENT_ID,
clientSecret: process.env.RIVET_CLIENT_SECRET,
webhooksSecretToken: process.env.RIVET_WEBHOOK_SECRET_TOKEN,
```

She therefore defines `RIVET_CLIENT_ID`, `RIVET_CLIENT_SECRET` and `RIVET_WEBHOOK_SECRET_TOKEN` once, and both constructors read them. One spelling detail matters when copying: the option is `webhooksSecretToken`, with a plural "webhooks", while the variable is `RIVET_WEBHOOK_SECRET_TOKEN`, in the singular. The two constructors differ elsewhere, in the `port` each receives and in the `installerOptions` given only to `TeamChatClient`.